`send` in the Python reference custom tool loop for Claude Managed Agents retries an event that fails to post. It waits 10 seconds between attempts, raises on 401 and 403, and drops an event on other status codes below 500 except 408, 409 and 429, since retrying cannot change those answers. The loop also answers several tool calls side by side instead of one at a time.

```python
async def send(event) -> None:
    while True:
        try:
            await sessions.events.send(session.id, events=[event])
            return
        except APIError as error:
            status = getattr(error, "status_code", None) or 500
            if status in (401, 403):
                raise
            if status < 500 and status not in (408, 409, 429):
                return
            await asyncio.sleep(10)
```